Fifteen percent is the fallback limit above which a disagreement between two hours estimates for one operation gets flagged, and it carries the label "default threshold, not plant-set". A plant replaces it with a line in its Plant context block:

`Variance flag threshold: <percent>`

The disagreement is calculated in code as (other − basis) ÷ basis, where the basis is the highest-ranked rung of evidence, with setup and run handled separately and both results recorded in the figures block. This variance check, run when at least two rungs exist, is part of quote-build in the Claude for Manufacturing plugin.